Media forecasts in three scenarios (low, base and high), budget allocations, and pacing plans are the outputs of one skill that Automations.app bundles in its PPC & Paid Media Skills plugin. The Claude marketplace listing specifies that spend is left unchanged while they are built. That skill is `ppc-budget-forecast`.